**An empty builder for the always-allow policy looks like a mistake to me. Is this really the intended Java code?**

```java
BetaManagedAgentsAlwaysAllowPolicy.builder().build()
```

It is the correct form in Anthropic's Java SDK v3 (Claude API version `2026-10-21`). This beta Managed Agents class had a required `type` that could hold a single value. The builder now fills that in, which leaves no required field for you to set. Classes in that position lose their `of(type)` factory method, since the enum it took is gone. The unions that include such a class lose the overload that accepted the enum too, and `ofAlwaysAllow(type)` is one example. Replace those older calls by building the object as shown above.